**`!fork` for moving a bug report in Claude Tag**

Claude Tag's `!fork` command forks a Slack thread into another channel. It is how you move a bug report from a general channel to the channel of the team that owns the code. Put the fix prompt in the fork:

```text
@Claude !fork #data-platform in acme/data-pipeline, reproduce the bug described in the linked thread, fix it, and open a draft PR. Done means CI is green and the PR links back here.
```

Both channels must be public, and you and Claude must both be in the target channel, which is `#data-platform` in this example.